**I read that Claude Sonnet 5 works out cheaper than Claude Sonnet 4.6 on coding tasks. I take it that's because it gets there in fewer tokens?**

It's the reverse on token count. In Anthropic's upgrade measurements on its SWE-bench Pro subset (478 problems, each model at its shipped defaults), Claude Sonnet 5 used more tokens per task than Claude Sonnet 4.6. The saving comes from price: Claude Sonnet 5 has a lower per-token price, and that reduction more than offsets the extra tokens. If you track only token volume after moving from Claude Sonnet 4.6 to Claude Sonnet 5, a rising count can hide a falling bill. Compare the two models on cost per completed task, which captures both the token count and the price.